Gardeners using a plant-care app can tick a box, partway through a chat, to hear only from a few horticultural society websites. The current workaround discards the chat and opens a new one with narrower web access, losing everything the gardener already explained.

Claude Managed Agents can make this change on the existing session, the stateful conversation with an agent. In the Python SDK, `client.beta.sessions.update()` changes `agent.tools` and `agent.mcp_servers`, and that covers permission policies as well as per-tool web settings such as `allowed_domains` and `blocked_domains`. A new domain list applies to the rest of the session.

Two conditions matter. The session's status must be `idle`, so a `running` session has to be interrupted first. The arrays sent also replace the old ones in full, so the update should carry every tool along with the toolset's `default_config` and `configs`.